# Credential lifetimes in self-hosted Claude Managed Agents on Kubernetes

A Kubernetes install of self-hosted Claude Managed Agents comes from two Helm charts. The `cma-server` chart runs the servers, and the `cma-sandboxes` chart runs a dispatcher, which polls the server for work and gives each session its own sandbox pod. Two credentials in this arrangement expire, and the operator has to renew each one before its date passes.

The first is the environment key, which a polling process presents to the server. It lasts 365 days. The second is the dispatcher's certificate, which lasts 825 days.

An aging environment key shows up in the server's log. Once a key is in its final 30 days, every request that uses it makes the server log a warning whose text begins `environment key is within 30 days of expiry`.

How a key is renewed depends on who created it. The key that the charts created is renewed by the server chart: whenever `helm upgrade` runs for `cma-server` and the key expires within 60 days, the chart stores a new key in the Secret. No other mechanism renews that key. The charts look after only their own key, so a key that you created for your own workers is replaced with `cma-server-admin`, the admin CLI at the top of the release archive. That replacement has three stages: create a new key for the same environment, move the workers to it, and revoke the old one.

The certificate is renewed by repeating part of the install. Return to the step named "Create the sandboxes' namespace and certificate," rerun its `openssl` command and the two `kubectl` commands that follow it, and then restart the dispatcher:

```bash
kubectl -n cma rollout restart deployment/cma-dispatcher
```